**Overrides, rotations, services and incidents through Claude**

Scheduling an override, following an on-call rotation, creating a service and managing an incident are all tasks that a person with a PagerDuty account can carry out through Claude. Each of the four is done with that account. The Claude marketplace entry that names these tasks as its purpose is the PagerDuty connector, described there as the official PagerDuty-hosted MCP (Model Context Protocol) offering.